# Reference card: the token refresh call to `auth.claude.com`

**Scope:** Linked billing under Claude Platform OAuth (beta), in Python. The call trades a customer's refresh token for a new token pair.

## Request

`POST https://auth.claude.com/v1/oauth/token`, with a JSON body:

| Field | Value |
| --- | --- |
| `grant_type` | `refresh_token` |
| `refresh_token` | The customer's stored refresh token |
| `client_id` | Your app's ID, such as `clid_01ABcDeFgHiJkLmNoPqRsTuV` |
| `client_assertion_type` | `urn:ietf:params:oauth:client-assertion-type:jwt-bearer` |
| `client_assertion` | The JWT that authenticates your app |

Anthropic's sample takes the JWT from the file whose path is in `CLIENT_ASSERTION_FILE` and strips surrounding whitespace.

## Transport

The HTTP library is `httpx2`, which is installed with the Anthropic SDK. The call allows 2 seconds to connect and 10 seconds for the answer. Here `request` is the body above, `tokens` is the stored record as it was before the sample marked it on hold, and `save_tokens()` is your own write to the secret store:

```python
try:
    response = httpx2.post(
        TOKEN_URL, json=request, timeout=httpx2.Timeout(10, connect=2)
    )
except (httpx2.ConnectError, httpx2.ConnectTimeout):
    save_tokens(connection_id, tokens)  # never sent: take the hold off
    raise
except httpx2.TransportError:
    lost = True
```

A failure to connect on this first request proves that the token stayed in the process, so the original record is restored and the exception propagates. Every other transport error is treated as a lost refresh that may have succeeded on the server. Leave automatic retries off this call, since a resend that arrives late ends the customer's link.

## Response (`200`)

| Field | Use |
| --- | --- |
| `access_token` | The new credential for calling Claude |
| `refresh_token` | Replaces the one that you sent |
| `expires_in` | `expires_at = issued_at + expires_in` |
| `refresh_token_expires_in` | `refresh_expires_at = issued_at + refresh_token_expires_in` |

`issued_at` is `int(time.time())`, captured ahead of the send, and both results are Unix seconds.